Working through a software company's filings, a credit-minded associate wants what the company owes split into near-term and longer-term obligations, with debt visible in both groups.

The balance sheet template in the initiating-coverage skill, which belongs to the equity-research plugin in Anthropic's anthropics/financial-services repository, uses that two-part layout in Step 6 of Task 2 (Financial Modeling). Current liabilities have five rows: Accounts Payable, Accrued expenses, Deferred revenue, Current debt and Other current liabilities, summed to `Total Current Liab.` Non-current liabilities have three rows: Long-term debt, Deferred taxes and Other non-current, summed to `Total Non-Current Liab.` A `TOTAL LIABILITIES` line follows both groups. Borrowings therefore appear twice, as Current debt in the first block and as Long-term debt in the second.